`ncr-writeup`, a skill in the claude-for-manufacturing plugin, cannot place parts from the consolidated dataset when the workbook has no `inventory` tab. The dataset contract tells it what to do instead: ask location by location, or read the ERP (NetSuite or Infor M3) or an inventory export, and record each answer as unverified until it is confirmed. It never treats the missing tab as zero on hand. This is a specific case of a general rule for every consuming skill: when a tab is absent entirely, report on what exists, name the missing entity and never treat it as empty.